**Seeing health trends across several months**

When health data was reviewed one month at a time, analyzing trends over multiple months was impossible for the teams at the International Rescue Committee (IRC), as Anthropic's customer story on the organization describes it. That changed with a tool piloted in Burkina Faso, which visualizes aggregate facility data for more than 15 core health and reproductive health indicators and works without an internet connection. The tool that made multi-month trend analysis possible is the offline HTML health dashboard the IRC built with Claude Enterprise.